A developer moves an agent to message threads (beta, Claude Messages API), sees that later requests now contain only the new messages, and finds that nothing is being cached. A thread does not switch on prompt caching by itself. Caching takes either cache breakpoints that you add yourself or one optional top-level field that requests it on every turn. That field is `cache_control`:

```json
"cache_control": {"type": "ephemeral"}
```